A quality engineer at a car-wash subscription service is writing allowed-or-denied test cases for the rule that saves conversation records into a customer's Amazon S3 bucket. She needs every requirement that a write must meet.

In the Enterprise Frontier Safeguards (EFS) Terraform setup file on Claude Platform, the rule is `TranscriptsWritesNamingTheKey`. It allows `s3:PutObject` on `transcripts/*` under this condition:

```hcl
Condition = {
  StringEquals = {
    "aws:SourceIdentity"                             = "anthropic-efs-transcripts"
    "s3:x-amz-server-side-encryption"                = "aws:kms"
    "s3:x-amz-server-side-encryption-aws-kms-key-id" = aws_kms_key.retention.arn
  }
  Null = { "s3:if-none-match" = "false" }
}
```

That yields four failing cases: another source identity, no request for SSE-KMS, a key not named by the bucket key's full ARN, and a missing `If-None-Match`. Because `If-None-Match` is required, S3 refuses a write onto a name that is taken. The published file is for review only; the customer runs the file from the **Connect storage** dialog box.